**Move and delete: two member actions on an enrollment**

Moving is an action a member can take on a Claude Academy enrollment held in a personal account: they move it to your organization, and from then on it counts toward your organization. That matters for the Admin API's `GET /v1/organizations/academy/enrollments`, which lists current members' enrollments that count toward your organization. Deletion has two triggers. The enrollment is deleted if the member deletes their Claude Academy data, and also if they delete their Claude account.